**What does `access_mode` = `all` mean in a Claude Tag Bundle's Activity Feed event?**

The value `all` stands for an `owner/*` repository entry. You'll find `access_mode` and `previous_access_mode` in the `github_access_changes` items of `ccr_agent_proxy_profile_updated`, the event for a change to a Bundle's repositories, instructions, or plugins.

Those two fields are what to read whenever a change adds or removes an `owner/*` entry. In that case the item lists no repositories that gained or lost write access, so a script that only inspects `repos_added`, `repos_removed`, `repo_ids_added`, or `repo_ids_removed` would miss the change. Have it compare the two mode fields as well. The Claude Tag API is in beta, for Claude Enterprise organizations only.